Adding up everything that `/v1/organizations/cost_report` returns does not capture Priority Tier spending on Claude Platform. That tier has a billing model of its own, so the cost endpoint of the legacy Usage and Cost API leaves its costs out. A Claude Console organization can still measure how much Priority Tier it uses by querying `/v1/organizations/usage_report/messages`, applying `service_tier` as a filter or a grouping, and reading the results marked `priority`.